Who can fetch the setup file and connect a Google Cloud Storage bucket for Enterprise Frontier Safeguards (beta)? That job belongs to an Organization Admin in the Claude Console, in an organization that has access to the feature. On Claude Platform, look for Enterprise Frontier Safeguards with a **Configure** button on the Console's Programs page to confirm access. On Claude Models on Google Cloud (Anthropic managed), the admin is someone on the Google Cloud project whose organization will use the bucket who holds `roles/claude.admin`.